`anthropic_rbac_role_permissions` is a data source in the Anthropic Terraform provider, which is in public beta and installs from the source address `anthropics/anthropic`. It lists the permissions held by a single RBAC (role-based access control) Role. One argument is required: `rbac_role_id`, a string holding the ID of that RBAC Role.

```hcl
data "anthropic_rbac_role_permissions" "example" {
  rbac_role_id = "<ID of the RBAC Role>"
}
```